**Q: Ran out of tokens mid-project. Can Meko carry my context to another model or editor?**

That is one of the cases Meko is built for. Meko, a plugin in the Claude marketplace that stores agent memory, conversations and knowledge base documents, lets users resume their context over time. It also lets them switch between LLMs (large language models) and IDEs (integrated development environments) and pick up where they left off. Meko's listing names three situations where this helps: a user runs out of tokens, an LLM goes down for a while, or the user wants to use a different AI provider.